Priya ships furniture hardware from a small warehouse and wants to understand what buyers are unhappy about. A line such as "Customers reported that deliveries arrived later than expected" would give her Claude's interpretation, not what anyone wrote.

The review-reputation skill in Anthropic's Small Business plugin tells Claude to support each feedback theme with verbatim customer quotes, each tagged with where it came from. The owner needs to see the customers' actual words, and the skill's gotchas file says paraphrase destroys the credibility of the report. Its good example looks like this:

**Theme: Slow shipping** (8 signals)
> "Ordered 2 weeks ago and still nothing — this is unacceptable." — [Gmail]
> "Package was 10 days late and support never responded." — [Zoho Desk]

The bracketed tags show Priya which tool each quote came from.